# Troubleshooting: Claude for M365 on Windows shows no chats or skills after an Office update

**Symptoms.** The Claude pane lists none of your earlier conversations or uploaded skills. The Instructions field in Settings is blank, and in Outlook so is Writing style. You may be asked to sign in or see the first-run screens again.

**Cause.** After the September and October 2026 Microsoft 365 updates for Windows (Version 2608 and 2609), Office can start the Claude for M365 add-in on a new storage folder that holds nothing yet. A later update can have the same effect. Anthropic is working with Microsoft on this behavior.

**Is the data gone?** No. It remains on the PC in the folder Office used previously. The add-in cannot reach that folder, and support cannot restore the data into the add-in. Your IT team can restore the earlier store.

**What to avoid.** Do not clear the Office add-in cache, because clearing it deletes the earlier data.

**What to do from now on.**

1. Open the **Skills** menu, hover over a skill you uploaded, and click the cloud icon, **Save to claude.ai**. You see this icon only when the add-in connects to claude.ai with a Claude account.
2. Third-party platform deployments, including those managed from the Enterprise Admin Console, have no cloud icon, and neither does Claude for Government. There, hold on to the original file of every skill you upload, and copy the text of a drafted or edited skill out of **Edit skill**.
3. Use **⋮ > Download Transcript** on conversations you need. The file is a record only, since the add-in cannot load it back. In a long conversation, summaries can stand in for some of the earlier messages.